`thinking: {"type": "disabled"}` turns off adaptive thinking in the Claude Messages API, but only on models that accept that value. Adaptive thinking, in which Claude determines per request whether to think, is on by default in this API. Where it is off by default, turn it on as in this Python SDK call:

```python
client = anthropic.Anthropic()

response = client.messages.create(
    model="claude-opus-5-6",
    max_tokens=16000,
    thinking={"type": "adaptive"},
    messages=[{"role": "user", "content": "Plan a three-step data migration."}],
)
```